**First time doing this. What are the actual steps to push a plugin to everyone's Claude Desktop using the org plugins folder?**

For Claude Desktop on 3P, an administrator follows three steps:

1. Create the `org-plugins/` directory, the system-wide folder Claude Desktop loads organization plugins from, on each device. Set it up so that only administrators can change it.
2. Copy each plugin's folder into that directory with your MDM or software-distribution tool.
3. Relaunch Claude Desktop.

After the relaunch, the plugin is listed on the **Plugins** page, where users install it themselves. The exception is a plugin you've configured to install automatically, which doesn't wait for users to install it.